**Anthropic Helm chart for MCP tunnels: install, then attach**

The Anthropic Helm chart puts the MCP tunnel stack on a Kubernetes cluster as a single Deployment and connects it to a tunnel. Installation is followed by a separate usage step. In that step, the developer takes an upstream MCP server, one of the servers reachable on the addresses configured under `gateway.config.routes`, and attaches it to a Managed Agent or to the Messages API. Access to MCP tunnels on Claude Platform must be requested beforehand, since they are offered as a research preview.